**Claude Console: setup materials on either registration route**

The Claude Console provides what a customer runs to create their own bucket for Enterprise Frontier Safeguards (EFS), however you registered that bucket. In the **Connect storage** dialog box, give the customer what the **Create in AWS** or **Create in Google Cloud** step shows. If you registered with the Admin API, fetch the materials from the Console: the setup file and its commands for Amazon S3, or the Terraform file and commands for Google Cloud Storage.